To keep its chat history tidy, a home-renovation estimator on Claude Opus 5.5 copies the wording of each status note into a plain assistant message and discards the block it came from.

That shortcut loses information. The notes are progress updates, a Messages API beta (`thinking.display` set to `"updates"`, beta `thinking-display-updates-2026-08-18`). Each one arrives as its own thinking block, right before the tool call that it introduces. The readable text is a summary, while the block itself is what gives Claude its full note on the next request.

The app should add the whole response to `messages`, exactly as it would with any thinking block. In Python, with `response` returned by `client.beta.messages.create`:

```python
messages.append({"role": "assistant", "content": response.content})
```

The summary text is for the homeowner's screen, and the intact block is for the conversation history.